**Q: Spotted a typo in a reminder I injected ten turns ago. It's just scaffolding, not real conversation. Safe to fix in place?**

Not on a model with preserved thinking, such as Claude Mythos 5.1 or Opus 5.5. The Claude API records every message before a thinking block in that block's `signature` and requires a match when the transcript is replayed. Injected reminders belong to those messages.

Rewording a reminder already sent, deleting it, or rebuilding it from your application's current state is an edit like any other change to an earlier turn. The thinking after that point is dropped (`drop_block`) or the request fails (`error`). Leave the typo in the stored copy and use the corrected wording in reminders that you append from now on.